The term *preserved thinking* names the Claude API behavior that sorts the thinking blocks your code returns into those Claude can use and those it can't. A thinking block contains reasoning from an earlier turn, and Claude can build on it only if your request includes it again. On models that have preserved thinking, such as Claude Opus 5.5 and Claude Haiku 5.5, each usable block stays in context and is billed as input. Return every assistant turn in exactly the form the API delivered it.